**Is there an audit event when an admin hooks up our own GitLab server?**

*We keep plugin marketplaces on a self-hosted GitLab, and I'm not sure what to search for.*

Search for `gitlab_configuration_created` in the Claude Compliance API activity feed, `GET /v1/compliance/activities`. The `GitlabConfigurationCreated` object is recorded when an organization admin creates a self-managed GitLab configuration, which is used for syncing plugin marketplaces. The configuration's ID is always present as `gitlab_configuration_id`. Three optional, nullable fields add detail: `display_name`, `hostname` (the hostname of the GitLab instance) and `port`, which is a number. Put the type in `activity_types[]` to filter the feed down to these creations.